Sending a first Zoom Team Chat message as a user account takes four steps when following the Zoom plugin's guidance. Step one checks that the Team Chat API, rather than the Chatbot API, fits the job. Step two obtains credentials during environment setup. Step three implements OAuth authentication, and step four sends the message. This sequence is the Team Chat API quick-start path, labeled Path 1, in the `build-zoom-team-chat-app` skill from the anthropics/knowledge-work-plugins repository.